Before touching the terminal, a developer at a bike-share analytics firm has to file a ticket describing the AWS role needed to apply for Anthropic's no-retention program. The cloud team's default roles cap sessions at one hour.

That default won't do. Requesting zero data retention (ZDR) access for Amazon Bedrock through the AWS CLI needs a session with at least one hour left, so the role must allow sessions longer than an hour. The ticket should also ask that the role can run the setup commands and has the `sts:GetWebIdentityToken` and `sts:TagGetWebIdentityToken` permissions. The developer's machine needs AWS CLI 2.42.0 or later.

The first command turns on outbound identity federation, which lets AWS confirm to Anthropic that the account is yours:

```bash
aws iam enable-outbound-web-identity-federation
```

A `FeatureEnabled` error means that it's already on.